The platform team for a video game studio's level-testing agent runs its usual upgrade of the sandbox Helm chart, and Helm stops with an error:

```
no matches for kind "SandboxTemplate"
```

The agent runs on self-hosted Claude Managed Agents on GKE. This failure appears when GKE removed the Agent Sandbox `v1alpha1` API before the environment was switched to `v1beta1`. The remedy is to reinstall the sandbox chart instead of upgrading it.

Timing matters, because the reinstall should happen only once the cluster no longer lists `v1alpha1`. Confirm with:

```bash
kubectl api-versions | grep agents.x-k8s.io
```

Also meet the requirements for the move: a server on the latest release, that release's archive with images pushed, Helm 3 or Helm 4.1.1 or later, cluster administrator rights, and automated sync turned off. Rehearse on a staging cluster if possible.